Integration tests, length-controlling prompts, and fresh cost and rate limit baselines are the items typically left for a developer to confirm once code targets a newer Claude model. They arrive as a closing checklist from the tool that made the edits, which also gave its reasons for the changes as it went. That tool is the `migrate` subcommand of the `claude-api` Agent Skill, invoked as `/claude-api migrate`.